A tool that keeps running with its original arguments after a Claude Agent SDK hook tried to rewrite them calls for a look at the structure of the hook's return value. The rewritten arguments, `updatedInput`, count only when nested one level down, never as a top-level key. That nested object must also state which hook type produced it, through `hookEventName`. Both belong inside `hookSpecificOutput`, as the second TypeScript return for a `PreToolUse` callback shows:

```typescript
// Wrong: top level, not applied
// return { updatedInput: { command: "new command" } };

// Right
return {
  hookSpecificOutput: {
    hookEventName: "PreToolUse",
    permissionDecision: "allow",
    updatedInput: { command: "new command" }
  }
};
```